An hourly interval or a restart, whichever brings the next check, decides how soon an overdue volume can be deleted once an agent is unpaused on self-hosted Claude Managed Agents under Docker Compose. For example, an operator unpauses an agent whose session has been idle beyond the limit and then restarts the stack. The check at that restart can delete the session's `/workspace` volume. The limit being enforced is the idle limit set by `CMA_SANDBOX_WORKSPACE_KEEP`.